**Q: If I rate one of Claude's answers in the Claude for M365 add-in and type a comment, what happens to what I wrote? Same question for the job role I typed in because mine wasn't listed.**

Rating a response and adding a comment is available with a Claude account sign-in. Your comment does leave the device and reach Anthropic's server at `pivot.claude.ai`. When that server forwards the usage event to Anthropic's event logging service, it passes along the comment's length and not its text.

A typed job role is handled similarly. If you enter a role that is not on the list, the server forwards the fact that you chose Other, without the words you typed.